Four values describe how an organization-owned plugin is offered to the whole Claude Enterprise organization or to one group: `required`, `auto_install`, `available`, and `not_available`. One of them must be sent as `installation_preference`, the only field in the request body. The same Plugins API call handles both first-time creation and later changes, has no effect if the target already has that value, and responds with the setting. With an Enterprise Admin API key holding `write:plugins`, send it to `POST /v1/organizations/plugins/{plugin_id}/installation_settings/{target}`.